**Turning an MCP server off or on mid-session**

An MCP server can be switched off while a Python Agent SDK session is under way, and switched on the same way. For stdio, SSE, and HTTP servers, turning one off takes away its tools, and the decision is stored for the project. The control is `toggle_mcp_server()` on `ClaudeSDKClient`, which takes the server's name and `True` or `False`.

```python
from claude_agent_sdk import ClaudeSDKClient


async def disable_server(client: ClaudeSDKClient, server_name: str) -> None:
    await client.toggle_mcp_server(server_name, False)
```